Readers of an Anthropic Cookbook should see API responses that demonstrate functionality and examples of successful execution. They should not see pip install logs, verbose debug statements or long stack traces, with one exception: a stack trace may remain when error handling is being demonstrated. Install logs are always hidden. The tool for hiding a cell's output is a line placed at its top:

```python
%%capture
```

This guidance comes from the Output Handling rules of the cookbook-audit skill in the anthropics/claude-cookbooks repository.